Curators at a science museum want to adjust Claude's behavior in their exhibits Slack channel by hand, and they are tired of the next Terraform apply reverting their edits. The developer agrees to drop the channel from code but fears that deleting the block will erase it.

The fear is justified: deleting an `anthropic_beta_claude_tag_slack_channel` block destroys the resource, which removes the channel from Claude Tag. Two methods end management and keep the channel:

1. Use a `removed` block.
2. Run `terraform state rm` on the resource, and only then delete its block.

Both also keep a Bundle target (`anthropic_beta_claude_tag_bundle_target`), the resource that attaches a Bundle to a channel or workspace. The channel's `deletion_protection` argument can stay `true`, since it stops neither method. All of this concerns the Claude Tag API, a beta for Claude Enterprise organizations.